A flower-delivery network writes card messages with Claude through the Claude API and is adding a second deployment on Amazon Bedrock. The engineer wonders whether the length rule for reusing a fixed style guide changes with the hosting platform, and whether the monitoring script will carry over.

In Claude prompt caching, the minimum cacheable prefix is the shortest run of opening tokens that a `cache_control` marker can store. It is set per model, and it applies on every platform where that model is available. Sonnet 4.6, for example, has a 1024-token minimum.

Amazon Bedrock comes with an extra step. Anthropic's docs also send Bedrock users to AWS's prompt caching documentation for three things: per-model minimums, failure behavior and usage-field names. Before porting a script that watches `cache_creation_input_tokens`, the engineer should look up the field names and the failure behavior there.